At a remote field office, Bashir administers machines whose traffic crawls through a slow proxy. Claude Code requests time out there before anything comes back, and he wants to give them more room.

The environment variable `API_TIMEOUT_MS` is the one to raise for slow networks or proxies. It is the time in milliseconds that each request attempt has to receive its response headers. The default is 600000, or ten minutes. To double it:

```bash
export API_TIMEOUT_MS=1200000
```

Bashir should know what the value leaves alone. After the headers arrive, `API_TIMEOUT_MS` places no limit on how long a streaming response runs. It therefore can't serve as an overall time limit on a long streamed answer, and a higher number helps with the wait for headers on each attempt.